Guests at a virtual wine-tasting event ask questions through a PHP web page, and the host dislikes the silence before Claude's whole answer shows up. The developer wants pieces of the response as they are sent and starts by checking what kinds of pieces there are.

Streaming in the Anthropic PHP SDK uses Server-Sent Events (SSE) and has its own method, `createStream`. It takes named parameters like those of `create` and returns something to loop over with `foreach`. Each event reports its kind in `$event->type`:

```php
use Anthropic\Messages\Model;

$client = new Client();

$stream = $client->messages->createStream(
    maxTokens: 1024,
    messages: [['role' => 'user', 'content' => 'Hello, Claude']],
    model: Model::CLAUDE_OPUS_5_6,
);

foreach ($stream as $event) {
    echo $event->type . PHP_EOL;
}
```

Events arrive one by one only if the HTTP client returns the body incrementally. The SDK configures Guzzle for this automatically when Guzzle is the discovered client.